**Editing a Slack workspace's stored Claude Tag settings**

Returning a workspace's Claude Tag setting to its inherited value takes a null for that setting, while settings that should stay the same are simply left out. Because one refused value causes the whole set of settings in the request to go unstored, a failed call leaves the workspace's stored settings as they were. This partial-update behavior belongs to Update Slack Workspace in the beta Claude Tag API:

```
POST /v1/organizations/claude_tag/slack_workspaces/{id}
```